A 10% spot-check means reviewing 10% and not 100%. When the corporate-legal practice profile, `~/.claude/plugins/config/claude-for-legal/corporate-legal/CLAUDE.md`, specifies that figure for Luminance or Kira results, Claude is instructed to keep to it instead of substituting its own judgment for the tool's output entirely. This limit is among the stated boundaries of `ai-tool-handoff`, a skill in the corporate-legal plugin of Anthropic's claude-for-legal repository.